The Claude API's bash and text editor tools are client-executed, meaning that the developer's own code does the work. Claude responds with a `tool_use` block describing the action it wants, the application carries out that action locally, and the outcome goes back to Claude in a `tool_result` block. The API itself is stateless, so keeping the shell session alive for bash, or keeping the filesystem in place for the text editor, is the application's job from one turn to the next.